The `data` array in a Claude API list response holds one page of results. On many list endpoints, the `limit` query parameter sets the maximum number of items per page, and the `page` query parameter takes an opaque cursor from an earlier response. The `next_page` response field supplies the cursor for the following page, or `null` when no results remain. For the beta Sessions API, a follow-up request has this form:

```http
GET /v1/sessions?limit=20&page=<next_page value>
```

Some list endpoints, such as the Models API, use a different cursor scheme.